Email Marketing for GoHighLevel, a MakeBox plugin in the Claude marketplace, comes with seven skills. They are `check-email-results`, `compare-email-campaigns`, `improve-email-subject`, `manage-email-templates`, `more-gohighlevel-tools`, `schedule-email-campaign` and `write-email-campaign`. Six of them deal with email campaigns, subject lines or templates, while `more-gohighlevel-tools` reads or changes the other parts of GoHighLevel.